Priya maintains an internal Python service at a logistics firm. She has written her own code to host a long-lived Claude agent and wants to stop maintaining it. Her lockfile pins the Anthropic Python SDK (anthropics/anthropic-sdk-python) at version 0.91.0, and she finds nothing in it for agents run through the API.

The product she is looking for is Claude Managed Agents, and her pinned version is one release too old. The Anthropic Python SDK added support for Claude Managed Agents in version 0.92.0, released on 2026-04-08. A day later, on 2026-04-09, version 0.93.0 added the advisor tool, which was released as a beta. Priya needs to raise her pin to at least 0.92.0 for Managed Agents, or to at least 0.93.0 if she also wants to try the beta advisor tool.